# Code review: a monthly cost export built on the Anthropic Admin API

A pull request adds a job that pulls cost data for a Console organization over raw HTTP. Its description shows the request in abridged form:

```http
GET /v1/organizations/cost_report
Host: api.anthropic.com
x-api-key: <workspace-scoped key shared with the chat service>
```

The author's note reads: "The Python SDK has no Admin API support, so this is hand-rolled."

**Comment 1, blocking: the key.** A workspace-scoped API key is rejected by Admin API endpoints, apart from `GET /v1/organizations/me`. This job needs something like an Admin API key (`sk-ant-admin...`). Please don't swap the chat service over to that key to keep one shared secret, because an Admin API key fails on the Messages API, as does a token scoped only to `org:admin`.

**Comment 2: the note is too broad.** All Anthropic SDKs, Python included, have carried the Admin API under `client.beta.organization` since the releases of August 26, 2026, and the CLI has it as `ant beta:organization`. Raw HTTP is still correct for this particular call: `cost_report` and its sibling `GET /v1/organizations/usage_report/messages` are legacy reports that stay supported but were left out of the SDKs.

**Comment 3, optional: an SDK route exists.** The Usage and Cost Analytics API is reachable at `client.beta.organization.analytics.usage` and `client.beta.organization.analytics.cost`. Being a Console organization is no obstacle, since it serves Console and Claude Enterprise organizations equally. It shares the `.analytics` accessor with the Claude Enterprise Analytics API, yet the two are distinct APIs.

**Comment 4: the header is fine.** An API key may travel in `x-api-key` or in `authorization: Bearer`. SDK and CLI releases on API version `2026-10-21` use the latter, and this hand-written request can keep the former.